**My team lives in Google Slides. How do I get a Claude Slides deck over there? I looked under Download and didn't see it.**

The option is under Share, and it requires that you've connected Google Drive to Claude. With that connection in place, do this from the deck:

1. Open Share.
2. Choose Export.
3. Under Send to, pick Google Slides.

An editable copy of the deck lands in your Google Drive. If you haven't connected Google Drive yet, do that first, because sending a Claude Slides deck to Google Slides depends on it.